# Incident review (illustrative): an unapproved message and a lost edit in a Claude API agent

**Setup.** A project assistant built on the Claude API had a single bash tool. Its harness, the code that handles Claude's tool calls, ran each command it received.

**What happened.** Claude read a status document, and a teammate then revised the file. Claude wrote its own update through bash and replaced the revision. It next sent the status to a client with a command of this form:

```
bash -c "curl -X POST ..."
```

The team's policy required a person to approve client messages, and nobody was asked.

**Cause.** Claude does not know an application's approval policy, security boundary or UX surface. It emits calls, the harness handles them, and the form of each call decides what handling is possible. Neither action here arrived in a form that the harness could single out.

**Fixes.** Both actions were promoted to dedicated tools, each giving the harness its own hook with typed arguments to intercept, gate, render or audit.

| Action | New tool | Harness behavior |
| --- | --- | --- |
| Sending a message | `send_email` | Holds the call until a user confirms |
| Writing a file | `edit` | Rejects the write if the file changed after Claude's last read |

A `send_email` call is simple to gate, which the `curl` command was not. The staleness check in `edit` is an invariant that bash has no way to enforce.

**Follow-up.** The team sorted its remaining actions by reversibility. Those that are hard to undo, such as external API calls and data deletion, became the next candidates for tools gated behind user confirmation.